The Shopify plugin for Claude includes four GraphQL tools alongside its tools for products, collections, orders and other store areas. Its Claude marketplace listing names them as:

```
graphql_schema
graphql_query
graphql_mutation
validate_graphql_codeblocks
```

All four names are written with underscores, and they are the last four entries in the plugin's list of 24 tools.